A fintech team's research assistant runs long analysis calls from Claude into an internal pricing model. Their cluster shows a chart version ending in "alpha", and an engineer is about to create a fresh token and apply the standard upgrade during business hours.

Both moves are premature. An MCP tunnel in Claude Enterprise on a `3.0.0-alpha` release of the chart uses different values and image names, so the usual upgrade steps don't fit. The engineer contacts the Anthropic account team for the right steps before creating a token or upgrading. Unlike a tunnel marked "This is a beta tunnel", an alpha tunnel isn't replaced: it keeps its ID, its domain, and its connectors. The upgrade can cut long calls, however, so the team picks a time when those pricing analyses aren't running.